"I no longer have it" is roughly what the agent replied when a genealogy site's developer asked for the plan it had used to index parish registers. The session had gone on for many follow-up questions since that job.

The plan was a dynamic workflow in Claude Managed Agents (beta), which the agent writes and uses to start a run. The API doesn't return it, so a printout depends on the agent's own context. Once an `agent.thread_context_compacted` event appears on the primary thread (the thread of the agent that started the run), the workflow may be gone from that context, and the agent may be unable to print it.

Looking for that event before asking is worthwhile, because the request is a paid turn. If the workflow is lost, rerunning won't restore it, since a new run has a new workflow. The run's events and threads remain to work from.